**Swapping toolsets between phases of a task**

An agent finishes its testing phase and drops `run_tests` while one test run is outstanding, then introduces a slow packaging tool. Both moves are allowed on the Claude Messages API: the outstanding call can still receive its result, and the newly defined custom tool can run as an async call. Don't take away the wait tool, because a request with a `"running"` or late result gets a 400 error unless that tool is available after the final message. These are mid-conversation tool changes, made with `tool_removal` and `tool_addition` blocks.